# What the claude-api Skill Knows

Code that calls the Claude API works well or poorly depending on a number of details. Anthropic's claude-api skill is meant to capture those details so that Claude can apply them while helping a developer. Anthropic gives three examples of what the skill holds: which agent pattern fits a given job, what parameters change between model generations, and when to apply prompt caching. The result, in Anthropic's account, is fewer errors, better caching, cleaner agent patterns, and smoother model migrations.

Two sample requests show this knowledge in use, and both can be made anywhere the skill is available.

The first concerns caching. A developer who asks Claude to "Improve my cache hit rate" gets help from the skill's prompt caching rules. Anthropic says many developers miss these rules, and the skill applies them.

The second concerns agents. When a developer says "Add context compaction to my agent," the skill walks the developer through the compaction primitives and the agent patterns found in Anthropic's docs. This request draws on the skill's knowledge of which agent pattern suits which job.

Knowledge of this kind goes out of date when models and APIs change. Anthropic states that the skill keeps pace with changes to its SDKs, so that a newly released model or a newly added API feature is covered as it arrives.